A developmental biologist has mapped where her neural cells appear to be heading, and now her advisor asks which genes are behind that movement in each cell population. She already has veloVI velocities stored in the layer `veloVI_velocity`. RNA velocity estimates a cell's future state from unspliced (newly transcribed) and spliced (mature) RNA.

The veloVI reference in the scvi-tools skill of Anthropic's bio-research plugin (repository `anthropics/knowledge-work-plugins`) handles this under "Driver Genes". It ranks genes with scVelo, imported as `scv`, grouping cells by `cell_type`, and then reads the top genes per cluster into a table:

```python
scv.tl.rank_velocity_genes(
    adata,
    vkey="veloVI_velocity",
    groupby="cell_type"
)

df = scv.get_df(adata, "rank_velocity_genes/names")
print(df.head(10))
```

The `vkey` argument points the ranking at the veloVI velocities, and `df.head(10)` prints the first ten rows of ranked gene names.